When a task needs tools from two remote Model Context Protocol (MCP) servers, a single Messages API call can carry both through the MCP connector (beta). Each server gets one toolset entry in `tools`, with the server's name filled in:

```json
{ "type": "mcp_toolset", "mcp_server_name": "mcp-server-1" }
```

That name refers to a separate definition giving the server's `type`, `url`, `name` and `authorization_token`. All of these definitions, one per server, are listed together in the `mcp_servers` array.